**Resumable Messages pricing**

Resumable Messages pricing is the set of rules for billing the requests that make up one turn. Under this Claude API beta (header `resumption-2026-10-08`), a turn is not always a single request: a first request can stop unfinished, and a resuming request that carries a resumption token continues it. Retries count toward cost as well. The API bills each retry that it serves, each served retry generates new output, and a retry can run server tools again.